A platform engineer, Wei, runs a scaffolding session that skips permission prompts and a review session that asks before acting. Notes between the two get stopped in both directions, while his two prompting sessions talk freely.

This follows from Claude Code's default for inbound cross-session messages, which operates when no `crossSessionInbound` value applies.

- A receiving session that prompts for permissions gets each message delivered. One is held for approval only when the sender identifies itself as bypassing permission prompts.
- A receiving session that bypasses permission prompts holds each message for approval, and delivers one when the sender identifies itself as also bypassing.

Wei's mixed pair therefore triggers a hold each way. He can approve messages one at a time, or set `crossSessionInbound` to `accept` so that Claude Code delivers each message. The default has exceptions, such as messages refused in some Agent SDK apps.